A lab manager drafted a two-column list for AI use, "allowed" and "forbidden," and found that half the lab's material fit neither. The lesson "Decide what data you can share with AI," part of AI Fluency for Scientists (beta) on Claude Academy, uses four categories: share it, change it first, ask first, or don't share it. The two middle categories give him a place for material that needs editing or someone's permission before it goes to an AI tool. In the exercise he drags seven cards into these bins. The course says that its own sort is not a rule. His institution's policy and his agreements decide, and it is fine if he sorts more cautiously than the course did.